**Q: I'm fairly new to this. Claude Code has been working on my laptop for ages, and now a request is rejected with something about my version being too old. Did I break my setup?**

The code you're describing points at the installed version. The Claude Messages API (`POST /v1/messages`) returns `claude_code_version_too_old` with HTTP status 400 when a request comes from a Claude Code version below a required minimum. That minimum can come from either of two places: the model you requested may require it, or your organization may.

The fix is the same in both cases: update Claude Code, then retry the request. You can confirm that this is the error by checking that `error.details.error_code` in the response body reads `claude_code_version_too_old`.